Requesting fast mode and getting it are separate things, so a Python program may want proof of how Claude Opus 5.5 served a message. The code below, written for the Anthropic Python SDK, sends a Messages API request with `speed="fast"`. Its final line outputs either `"fast"` or `"standard"`, the speed at which the request really ran, by reading `response.usage.speed`.

```python
client = anthropic.Anthropic()

response = client.messages.create(
    model="claude-opus-5-5",
    max_tokens=1024,
    speed="fast",
    messages=[{"role": "user", "content": "Summarize this changelog"}],
)

print(response.usage.speed)
```